# Worked Example: Matching a Pitch's Tasks to Pitch Agent Components

Suppose an investment banking analyst must prepare a pitch about a target company. Pitch Agent, a plugin found on the Claude marketplace at claude.com/marketplace/plugins/pitch-agent, is listed as running from comps (comparable companies), precedents (earlier transactions) and LBO (leveraged buyout) through to a branded pitch deck, end to end. The analyst's tasks line up with its components as follows. The order is illustrative.

1. **Starting the pitch.** The analyst supplies the target company and a strategic situation, for example "exploring strategic alternatives". These are the inputs of pitch-agent, which the listing calls an end-to-end investment banking pitch agent. It pulls comps and precedents from market data autonomously.

2. **Adding an equity valuation.** A Discounted Cash Flow (DCF) model is the job of dcf-model. Its financial data comes from SEC filings and analyst reports, and it builds cash flow projections that include a WACC (weighted average cost of capital) calculation.

3. **Bringing in a new quarter.** Once fourth-quarter figures are out, the analyst can ask to "update the deck with Q4 numbers". That wording is a listed trigger for deck-refresh, as is "refresh the comps". The component updates presentations for quarterly refreshes, earnings updates, comp rolls and rebased market data.

4. **Reviewing the slides.** Before the deck goes to the client, ib-check-deck can review it. This quality checker examines a pitch deck or client-ready presentation for number consistency across slides, data-narrative alignment and language polish.